**Our AI security pilots never reach production because nobody can sign off on controls. Does PwC have something built on Claude for that?**

PwC's Claude Native Cybersecurity offering targets this. Anthropic's May 21, 2026 article said it addresses two problems CISOs (chief information security officers) raise together: getting AI safely into production and modernizing the cyber function itself. It has two parts. Secure AI Adoption moves enterprises from sandbox to production in weeks rather than quarters, with deployment, governance and audit evidence for the CISO and CRO. Scaled Frontier Defense integrates Claude Opus-powered agentic reasoning into existing vulnerability management, detection, security engineering and GRC (governance, risk and compliance) workflows, enabling autonomous execution within defined guardrails and auditability.